Priya runs security operations at a logistics company, and her team already uses data loss prevention tools. Now that staff type questions into Claude, she wants to know whether those same tools can look at a prompt first.

Anthropic's answer is inference hooks, announced in beta on August 5, 2026. The feature lets an organization's security tools, such as its data loss prevention tools, check prompts before they reach Claude. The check happens on the organization's side: Priya's company points Claude at its own AI security server, and each governed prompt waits for that server's allow or deny verdict. The beta is for Enterprise organizations, so her company needs that account type, and someone with the Owner or Primary Owner role has to do the setup.